**Reference card: fixing Claude Desktop from outside the app**

Some problems with Claude Desktop and its Code tab (the app's Claude Code surface) are diagnosed or solved with operating system tools. This card pairs each tool with its use.

| Tool | Platform | Use it when |
| - | - | - |
| Cmd+Q, then Force Quit (Cmd+Option+Esc) | macOS | The app won't quit |
| Task Manager (Ctrl+Shift+Esc) | Windows | The app won't quit |
| Run as Administrator | Windows | The installer reports a concurrent installation that doesn't exist |
| Your regular terminal | Any | A session can't find installed tools |

**Ending a stuck app.** On a Mac, try Cmd+Q first. Should Claude ignore it, bring up Force Quit, select Claude in the list, and click Force Quit. Windows users end the Claude process from Task Manager.

**A false installation conflict.** An error on Windows may claim that another installation is in progress. When no other installation is running, try the installer again as Administrator.

**Missing commands.** Claude may report during a Code tab session that `npm`, `node`, or another CLI command can't be found. Run the same command in your everyday terminal to confirm that it works there. Next, check that your shell profile sets up PATH properly. Finish by restarting the desktop app so that it reloads environment variables.